Lena maintains a small open-source library and planned to leave a repeating check in a remote Claude Code session overnight, so that Claude would look at her build every so often while she slept. She assumed the waiting check would hold the session's container open until morning.

The command she had in mind is `/loop`, and remote sessions carry a catch: a pending loop there doesn't keep the container alive. For that reason Claude Code 2.1.172, released June 10, 2026, stopped promoting `/loop` in remote sessions.

Lena should not count on a waiting loop to keep her remote container running through the night. The change also explains why Claude Code 2.1.172 no longer suggested the command to her while she worked remotely. The release note concerned remote sessions only.